**Does Anthropic keep a server-side record of each fallback credit token, with a use counter that resets the clock?**

Not outside message threads. There, a fallback credit token (beta on the Claude API) is stateless, and the API stores nothing about it. You can redeem it any number of times during its lifetime.

That lifetime is 5 minutes, measured from the refusal and not from the latest use. Once it ends, a retry gets a 400 error or the reason `expired`.

No endpoint reads a token or revokes one. Token counting rejects the `fallback_credit_token` field, so leave it out of those calls.

Tokens from message threads follow another rule: each allows 1 use.